**Code review question: a PR adopts Claude message threads and deletes our caching markers as "redundant." Approve?**

Request changes. Message threads, which are in beta, and prompt caching solve different problems. A thread stops the conversation from being resent while it lasts, which lowers time to first token, the delay before output starts. It does not lower cost, because the model still reads the whole conversation. Prompt caching is what bills the repeated prefix at the cache-read rate instead of the input price. Ask the author to keep `cache_control` on every request, including requests inside a thread, and to describe the change as a latency improvement.